REST API calls in a Zoom co-browsing integration use a private pair of credentials that must stay server-side: the API Key and the API Secret. That pair is optional. It makes up two of four credentials, alongside the SDK Key and SDK Secret, all shown on the Cobrowse tab of a Video SDK App at marketplace.zoom.us (Zoom Marketplace). The zoom-cobrowse-sdk skill describes this set of four as the credentials for the Zoom Cobrowse SDK.